# Worked example: tracing three `tools/call` requests through MCP sampling

This trace follows a weather question through tool-enabled sampling in Model Context Protocol (MCP) version `2026-07-28`. Sampling lets a server request an LLM generation through the client. It is deprecated in this version, and new implementations SHOULD NOT adopt it. The client here has declared the `sampling.tools` capability, which tool-enabled requests require.

**Request id 1.** The client sends `tools/call`. The server needs more information, so it replies with an `InputRequiredResult` holding a `sampling/createMessage` request with messages and tools. The user approves or modifies that request before the client forwards it to the LLM.

**Request id 2.** The LLM's response asks for tools. After the user reviews and approves the calls, the client sends `tools/call` again under a new id to return this result:

```json
{
  "role": "assistant",
  "content": [
    { "type": "tool_use", "id": "call_abc123", "name": "get_weather", "input": { "city": "Paris" } },
    { "type": "tool_use", "id": "call_def456", "name": "get_weather", "input": { "city": "London" } }
  ],
  "model": "claude-3-sonnet-20240307",
  "stopReason": "toolUse"
}
```

One result carries two calls to the same tool, told apart by `id`. Each block has `type`, `id`, `name` and `input`, and `stopReason: "toolUse"` signals that tool calls are being requested. The server runs both lookups and sends a second `InputRequiredResult`; the user approves this continuation too.

**Request id 3.** The LLM now produces text, with `role: "assistant"`, `content` of `type: "text"` and `stopReason: "endTurn"`. Once the user approves it, the client delivers it in a third `tools/call`. The server processes this final response and may carry the conversation further.